A model or an organization can require a minimum Claude Code version. If a request reaches the Claude API's Create a Message endpoint from a Claude Code version below that minimum, the API rejects it with status 400. Updating Claude Code and retrying is the remedy. In the response body, `error.details.error_code` holds the value `claude_code_version_too_old` for this case.